Branch naming conventions, deployment processes and code review requirements are examples of workflow instructions that Claude may be unable to infer from a codebase, so a person adds them to the generated CLAUDE.md context file. The same pass checks accuracy, cuts generic guidance irrelevant to the project, and ends with a commit to version control for the team's benefit. Anthropic's guide of November 25, 2025 lists these as next steps after running `/init` in Claude Code.